# How an MCP client gets from a 401 to a client ID

The Model Context Protocol (MCP) authorization specification, version 2026-07-28, defines an OAuth 2.1 flow for HTTP-based transports. Authorization is optional in MCP. Implementations on the STDIO transport SHOULD NOT follow this flow, and they take credentials from the environment instead. Three parties are involved: the MCP client (an OAuth client), the protected MCP server (a resource server), and the authorization server that issues access tokens.

The flow opens with a refused request. The client sends an MCP request that carries no token, and the MCP server replies with HTTP 401 Unauthorized and a `WWW-Authenticate` header. From that header the client takes the `resource_metadata` URL and asks the MCP server for its Protected Resource Metadata. That document names one or more authorization servers, and the client determines which one to use.

Discovery then moves to the chosen authorization server. The client makes a GET request for that server's metadata, trying the OAuth 2.0 and OpenID Connect discovery endpoints in priority order. This step comes before registration.

Registration supplies the client's identity. An MCP client MUST hold a client ID before it initiates the authorization flow, and there are three ways to obtain one: Client ID Metadata Documents, pre-registration, or Dynamic Client Registration. A pre-registered client uses the `client_id` it already has. A client using Dynamic Client Registration sends `POST /register` to the authorization server and receives client credentials in return. That mechanism is deprecated, and it remains only for backwards compatibility with authorization servers that do not support Client ID Metadata Documents.